On a manual control such as `oauth_conditional_access`, a recorded statement that the control is Completed can stop counting in two ways. A person may clear it or change it on the claude.ai Security posture page, or it may run until its end date, if it was saved with one. Both endings apply to attestations on any Security posture control, not only manual ones. The end date is named `review_date`.